To resume a Claude message thread from its threshold compaction summary, drop every earlier message and all other blocks of the summarizing response. Open with an `assistant` message that contains just the `compaction` block. Resend `system`, `tools`, the `compact_20260112` edit with pausing on, and the beta headers `compact-2026-01-12` and `message-threads-2026-08-12`, all in a thread create request. These body fields show the shape:

```json
{
  "messages": [
    { "role": "assistant",
      "content": [{ "type": "compaction", "content": "[summary text]" }] }
  ],
  "context_management": {
    "edits": [{ "type": "compact_20260112", "pause_after_compaction": true }]
  },
  "thread": { "type": "create" }
}
```